# Linked and unlinked workspaces in Enterprise Frontier Safeguards

Some companies build a product on Claude Platform and serve their own customers through it. With Enterprise Frontier Safeguards (EFS), such a platform can let a customer hold their own Amazon S3 or Google Cloud Storage bucket. A *linked workspace* connects that customer to the platform's traffic.

A workspace becomes linked when it is created. An Admin API request links it by setting `user_profile_id` to the customer's user profile ID. In the Claude Console, the equivalent step is to follow **Create workspace** and select **Use this workspace exclusively for one of your customers**. The customer chosen at that moment stays for good, since it can be neither swapped nor removed. If a platform later serves a second customer with the same workspace and user profile, the second customer's safety data lands in the first customer's bucket, under the first customer's key.

The link matters only for traffic that passes through it. A workspace with no link to the customer does not reject that customer's requests. It accepts them and applies its own key, its own bucket, and its own retention settings to the data, so a request that succeeds is no proof of correct routing. The platform has to send the customer's requests through the linked workspace and include the user profile ID on each one.

Testing follows the same rule and needs both parties. Before any real traffic flows, the platform sends test requests, each carrying the customer's user profile ID, through the linked workspace. The customer then looks in the bucket for new objects, and on Google Cloud Storage those appear in the customer's own folders. Objects can take some time to show up, so an empty bucket right after a test does not settle the question.